`CallToolRequestParams`, the parameter type of the `tools/call` request in Model Context Protocol (MCP) version 2026-07-28, gets its five fields from two places. It inherits `_meta`, `inputResponses` and `requestState` from another type, `InputResponseRequestParams`. It then declares two fields of its own: `name`, which identifies the tool a client is invoking on the server, and `arguments`, which holds the arguments for that call.